Olu maintains a thin in-house HTTP wrapper for the Claude API at an insurance-quoting company. He is adding a function that removes a callback registration, and he has to decide which headers the function enforces and which ones callers may skip.

For the Delete Organization Webhook Endpoint method, `DELETE /v1/organizations/webhooks/{webhook_endpoint_id}`, the two Anthropic headers differ. `anthropic-version` is an optional string; a value such as `2026-10-21` can be sent. `anthropic-beta` is an array of AnthropicBeta values, and it must include `webhooks-2026-10-07`. Leaving that value out yields `404`, exactly as if the API did not exist.

Olu makes his wrapper always add `webhooks-2026-10-07` to the beta list and leaves the version header up to the caller. The beta feature still depends on Anthropic turning it on for his organization, and organizations with HIPAA readiness enabled cannot use it.